Sharing, invitations, breakout rooms, recording and the full set of meeting APIs are all available to a Zoom App when it is shown as a sidebar panel while a meeting is under way. The Zoom Apps SDK reference in the partner-built Zoom plugin, kept in Anthropic's knowledge-work-plugins repository, calls this surface the primary context and the one apps run in most commonly. The `runningContext` value returned by `config()` for it is `inMeeting`.